An outflow total of $0 leaves nothing to propagate to a swap's inflow legs, so such a transaction is left out of ASC 845 repricing in TRES Finance. A missing value is treated slightly differently: when the outflow `fiatValue` is null, the transaction is both skipped and flagged. These two cases, labelled "Zero-value legs" and "Missing fiat values", are error-handling rules of the tres-asc845-swap-reprice-skill in the TRES Finance plugin for Claude Code.